Getting new Claude capabilities as soon as they launch matters to a three-person team that sells a spreadsheet formula helper. The product currently calls Claude through `InvokeModel` on Amazon Bedrock's `bedrock-runtime` endpoint, and the team would like its Claude spending to keep running through AWS.

Claude Platform on AWS fits this combination. It is an alternative to the Bedrock route that Anthropic operates, its billing goes through AWS Marketplace, and feature access is typically same-day. The word "typically" matters for planning: same-day access is the usual pattern, not a promise for each feature.

Because the team is an existing Bedrock user, it can follow Anthropic's migration guide to make the move. The path it would be leaving, `bedrock-runtime`, is the Bedrock endpoint that offers the `InvokeModel` and `Converse` APIs with AWS event-stream encoding.